**We've built a few Zoom integrations, and now we're adding whiteboard access over MCP. Am I right that we should begin with a user's own authorization and hold off on the server-to-server route?**

Yes, that matches the practical guidance in the Zoom plugin, a partner-built Claude plugin in the anthropics/knowledge-work-plugins repository. Its Whiteboard MCP reference says to use user OAuth first for Zoom Whiteboard MCP. Server-to-Server (S2S) OAuth is something to rely on only after you have confirmed that your app can mint tokens and execute tools with the required Whiteboard scopes. User OAuth was the verified working path for `list_whiteboards` and `get_a_whiteboard`, whereas S2S is described as able to reach the gateway and complete `tools/list`, with read execution left to validate per app.